A ski resort's concierge app has a finished equipment availability report ready at the moment a response comes back paused, with a server tool call still lacking its result. The developer attaches the report right away, and the request succeeds, so the approach looks safe.

Acceptance isn't the whole story. The report is a late result, the outcome of an async tool call sent after its first result. The Claude Messages API accepts a late result with a paused response, but Claude might treat it as text in the other tool's output, tell the user, and wait.

When a response with an unfinished server tool or MCP connector call has `stop_reason` `pause_turn`, send the response back with no `user` message after it. Hold the availability report, and send it after the next response that isn't paused.